Monitoring built on status codes, SDK exceptions and batch results has a blind spot with Claude API structured outputs on Claude Opus 5.6 and Claude Sonnet 5.6. When the output never fits the requested JSON schema, the status is 200, the charge applies, a batch records `succeeded`, and no SDK retry or API error occurs. The signal to look for is `stop_reason: "schema_enforcement_failed"`, and application code has to test for it. Amazon Bedrock is the exception, reporting the failure as a 400 or an `error` event.